# Briefing: access control in the Claude Code Telegram plugin

**Subject.** The `telegram@claude-plugins-official` plugin forwards messages from a Telegram bot to a Claude Code session. Its access policy governs how the bot treats the people who message it.

**Default.** The policy starts as `pairing`. A user sends the bot a direct message (DM), receives a 6-character pairing code in reply, and enters that code in the Claude Code session:

```
/telegram:access pair <code>
```

From the next DM onward, the user's messages reach the assistant. Telegram bots accept DMs immediately, so the server invite step that Discord needs has no counterpart here.

**Identities.** Access control works with numeric Telegram user IDs. A user can get their own from @userinfobot, but pairing performs the lookup, so someone who pairs never has to touch a number.

**Recommended follow-up.** Pairing exists to capture IDs. The plugin's README advises moving to the `allowlist` policy once you are in, so that strangers don't get pairing-code replies. You can ask Claude to make the change or run the command directly:

```
/telegram:access policy allowlist
```

**Several bots.** One machine can run multiple bots with different tokens and separate allowlists. Each instance needs `TELEGRAM_STATE_DIR` pointed at a different directory.

**A setting with a limit.** `ackReaction` accepts only emoji from Telegram's fixed whitelist.

**Further detail.** The plugin's ACCESS.md file documents DM policies, groups, mention detection, delivery config, skill commands and the schema of `access.json`. It is also the place to look for group and multi-user setups, which go beyond the default single-user DM flow.